Yuki, an embedded engineer working on a Linux kiosk, receives each Zoom video frame as one long run of bytes. Before she can turn it into a picture for her Qt window, she has to know where each color component begins.

The Zoom plugin's SDK wrappers guide (`anthropics/knowledge-work-plugins`) shows the layout in `convertYUV420ToRGB`, which reads a planar YUV420 buffer. Planar means that the Y, U and V components are stored as three blocks, one after another.

```cpp
QImage convertYUV420ToRGB(const unsigned char* yuvData, int width, int height) {
    QImage image(width, height, QImage::Format_RGB888);

    const unsigned char* yPlane = yuvData;
    const unsigned char* uPlane = yuvData + width * height;
    const unsigned char* vPlane = uPlane + (width * height / 4);
```

The Y plane starts at `yuvData`. The U plane begins `width * height` bytes later, and the V plane begins `width * height / 4` bytes after the U plane's start. The function returns a `QImage` in `QImage::Format_RGB888`.